The marketing lead at a language-learning startup is mapping every step of a creator-style ad campaign, from the first instructions to a creator through versions for other markets. He wants to know how much of that path one Claude plugin addresses.

UGC Video Ads Skills - Automations.app, a plugin in the Claude marketplace, has 17 skills for user-generated content (UGC) video ads. According to its listing, they cover creator briefs, first-three-second hooks, scripts, product demonstrations, testimonials, vertical 9:16 production, captions, editing, creative variants, testing, measurement, localization and compliance.

He can match these topics to his map: briefs, hooks and scripts at the start; demonstrations, testimonials, 9:16 production, captions and editing in the middle; variants, testing, measurement and localization later. The listing also says the plugin is instruction-only, so it doesn't record, generate or publish media.